The 1.x release of the `anthropic` Python SDK, the client library for the Claude API, no longer contains the long-deprecated API surface that 0.x still shipped. Among the removals are the Text Completions API, recognizable in code by `completions.create`, `HUMAN_PROMPT`, `AI_PROMPT` and `max_tokens_to_sample`, and the `LegacyAPIResponse` class. A project that still relies on removed surface has to change those call sites as part of its upgrade from 0.x.